The Zoom plugin's Unity Video SDK troubleshooting guide, "Unity Common Issues", opens with the case headed "Missing API from native docs". Its first instruction is to confirm that the API exists in the Unity wrapper reference, the documentation for the Unity wrapper, and not just in the native SDK docs. Its second is to implement fallback logic for features that the wrapper does not support. The Zoom plugin is a Claude plugin in Anthropic's `knowledge-work-plugins` GitHub repository, under `partner-built/zoom-plugin`.